**`since` and `until` in the Claude for Government Compliance API**

`since` and `until` are optional query parameters of the Claude for Government Compliance API that bound the audit events by time. `since`, also written `created_at.gte`, sets the earliest event time to return. `until`, also written `created_at.lte`, sets the latest. Each takes an RFC 3339 timestamp or epoch seconds. For exclusive bounds, the API accepts `created_at.gt` and `created_at.lt`. In a URL built by hand, a `+` in a time offset must be written as `%2B`.